**`cited_text` holds the passage, not Claude's phrasing**

`cited_text` gives the passage from the document that supports a claim in a Claude API response with citations enabled. The `text` of the block that carries the citation is the wording of the answer, and it can differ. In this example the answer uses two words while the citation supplies the full sentence.

```json
{
  "type": "text",
  "text": "important findings",
  "citations": [
    {
      "type": "content_block_location",
      "cited_text": "These are important findings.",
      "document_index": 2,
      "document_title": "Custom Content Document",
      "start_block_index": 0,
      "end_block_index": 1
    }
  ]
}
```